**`json_schema` format in a Claude Messages API request**

`output_config.format` with the type `json_schema` is where a request sends the schema for structured outputs, the Claude API feature that makes a response follow a JSON schema. This example asks for an object with one required string, `city`, and no other properties. Read the JSON from the last `text` block when `stop_reason` is `end_turn`, because other stop reasons can leave it missing or incomplete.

```json
{
  "output_config": {
    "format": {
      "type": "json_schema",
      "schema": {
        "type": "object",
        "properties": { "city": { "type": "string" } },
        "required": ["city"],
        "additionalProperties": false
      }
    }
  }
}
```